**Q: First `claude -p` run on a fresh machine takes a few seconds longer to get going than I expected. Something wrong with my install?**

Probably not. Claude Code 2.1.325, dated November 13, 2026, changed how `claude -p` behaves when it has no cached account data: it waits for that data before sending its first request. The release noted that a first run in a clean environment can therefore start a few seconds later. The wait is tied to the account data not being cached, so an environment that starts clean, like your fresh machine, is where you would notice it.